An administrator who tries to save an API key or bearer token in the Enterprise Admin Console for Claude Desktop is refused if the console recognizes the value as a credential. Such credentials for the inference provider or MCP servers belong on users' devices, and Anthropic doesn't store them. Two setups allow a secret to be entered: Google sign-in to the provider, and a managed MCP server that signs in with Google. In both, the accepted value, which Anthropic stores, is the client secret of a Google Desktop-app OAuth client, a secret that Google doesn't treat as confidential.